A finance manager at a mid-sized manufacturer sees depreciation come out absurdly high in a cash flow forecast, and a few cells show #REF! errors. The formulas looked right when they were first typed.

The dcf-model skill in Anthropic's financial-services repository names the cause for discounted cash flow (DCF) models: formulas get written first, headers get inserted afterwards, and every row reference shifts. Formulas in the free cash flow (FCF) section then point at the wrong assumption rows, which leads to #REF! errors. Its examples:

```
D&A:   =E29*$E$34    // Should be $E$21
CapEx: =E29*$E$41    // Should be $E$22
```

The fix Claude is told to follow is to lock the row layout first and write formulas second. In practice that means writing all headers, labels, section dividers and blank rows, then adding formulas against those fixed positions and testing them immediately.